No infrastructure to operate and security by default are available to developers who want Claude to call tools from code: a tool definition enables it. Anthropic runs the containers, executes the code in a Python environment optimized for Claude, and secures tool call communication. It suits anyone who needs no execution environment of their own and uses a supported model, like Claude Sonnet 5.5, on the Claude API, Claude Platform on AWS, Claude Models on Google Cloud (Anthropic managed) or Microsoft Foundry (hosted on Anthropic). This is Anthropic-managed execution of programmatic tool calling, requiring `code_execution_20260120` or later.